**Q: We want to look into a settings change from a few months back. If we enable the Claude Platform Compliance API today, it'll backfill that history, won't it?**

It won't. Logging in the Compliance API begins once the API is enabled for your organization, and historical activities from before that point aren't available. A settings change made months before enablement would therefore not appear in the activity feed, the API's log of security-relevant events. The record starts when the API is enabled, which you request through your Anthropic account team, and only activity from then onward can be retrieved through it.